**MEMORY.md truncation warning and MCP authentication notice**

The MEMORY.md truncation warning in Claude Code, shown when that file is cut short, was improved in version 2.1.268 to say how many lines were cut and where the cut starts. A second notice changed in the same release. The "N MCP servers need authentication" startup notice now announces each server once instead of at every launch.